If Auto can't be chosen in the Claude desktop app's Code tab, because it's grayed out or absent, the things to check are the model, the Desktop version, and the organization's settings. Auto is one of the permission modes, the options that govern whether Claude asks before acting. They are changed mid-session through **Permission mode** in the prompt box's **+** menu when that entry appears, and otherwise through the mode selector in the row beneath the prompt box. Cowork uses a separate set of permission modes.